**Q: We've been an AWS shop for years and know the services well. If we add generative AI to our app through Amazon Bedrock, does that experience carry over?**

It does. Amazon Bedrock lets you integrate generative AI capabilities into your applications, and deploy them, using the AWS services your team is already familiar with, and it lets you do so securely. Bedrock is a fully managed, serverless service, so it adds no infrastructure for you to manage. Through its single API you get a choice of foundation models from leading AI companies, including Anthropic's Claude models.